**Results that carry no verdict on the prompt**

Resuming an old conversation on the Claude API, or referring to a request made from another workspace, can leave cache diagnostics (the opt-in, platform-dependent comparison of consecutive requests) with nothing to compare against. The same happens if the earlier call was sent without its `diagnostics` object. These are the usual situations behind `previous_message_not_found`. Code that handles diagnostic results should group that value with `unavailable`, because both signal that the server made no comparison.